Delete a meeting's archived files is the single API that distinguishes Zoom's two classic OAuth write scopes for recordings. Both cover creating recording registrants, updating a registrant's status and registration questions, updating meeting recording settings and an archived file's auto-delete status, getting a meeting transcript, recovering meeting recordings or one recording, and deleting meeting or webinar recordings, recording files and transcripts. In the Zoom plugin's `classic-scopes.md` (Anthropic's knowledge-work-plugins repository), the extra API appears under `recording:write:admin`, for all user recordings, and not under `recording:write`, for your own.